A team lead, Sofia, has three wishes for Claude Code: run the formatter after edits, have security and performance looked at by something specialized, and give all eight developers the same toolkit. She is unsure which kind of automation fits each.

The decision framework of the claude-automation-recommender skill, in the claude-code-setup plugin, separates them. Hooks, automatic actions on tool events, are for repetitive post-edit actions like formatting and linting, protection rules like blocking sensitive file edits, and validation checks like tests and type checks. Subagents, specialized reviewers that run in parallel, are for specialized expertise (security, performance), parallel review workflows and background quality checks. Plugins, installable collections of skills, are for needing multiple related skills, wanting pre-packaged automation bundles, or team-wide standardization.

Her formatter is a hook, her reviews call for subagents, and her shared toolkit points to a plugin.